**Q: Our router sends traffic to a mix of Claude models. Which ones can take the two top effort levels?**

The top two levels of Claude's effort parameter, which sets token spending per response, are `max` and `xhigh`, and support splits three ways:

- **Both levels:** Claude 4.7 and later models.
- **`max` only:** Claude Mythos Preview, Claude Opus 4.6 and Claude Sonnet 4.6. These three don't support `xhigh`.
- **Neither:** any other model, since those three are the only additional models with `max`.

It's easy to assume a model with the highest level also has the one just below it, and that assumption fails for these three. Have your router avoid sending `xhigh` to them.